**The `grep -E "relay authenticated|at capacity"` filter**

`grep -E "relay authenticated|at capacity"` narrows an MCP tunnel client's log to the two kinds of line that decide verification after a forward proxy setup in Claude Enterprise. The same filter serves Helm and Docker Compose installs. Its output passes only if both conditions hold: the `relay authenticated` lines, which show that Anthropic accepted the connect token, list your route names, and no `at capacity` line is present. On Docker Compose, in the deployment directory, the filter is applied like this:

```bash
docker compose logs tunnel-client | grep -E "relay authenticated|at capacity"
```